A vineyard-tour business opens a separate set of agent notes for each harvest season. The developer is asked which sets were started between September and November, retired ones included, and her first script fetches everything and compares dates in a loop.

Claude Managed Agents can filter for her. Each set is a memory store (public beta), a workspace-scoped collection of small text documents that persists across sessions. The `list` operation on stores accepts `created_at_gte` for the start of a creation-time range and `created_at_lte` for its end. It also accepts `include_archived`, the filter that concerns stores that have been archived.

Once she has found a store, the other operations are `retrieve`, `update`, `delete` and `archive`. She should treat `archive` with care, because there is no unarchive and an archived store can't be updated or attached to new sessions.